**Worked example: counting blocks in Claude Code auto mode**

In Claude Code's auto mode, a classifier model decides whether the actions it reviews may run. Two counters determine when auto mode pauses and Claude Code starts prompting again: 3 blocks in a row, or 20 blocks total. Both numbers are fixed, and no setting changes them.

Consider a terminal session that has the countdown, meaning the timed prompt that can appear after three blocks in a row. Claude takes these steps:

1. Claude attempts an action, and the classifier blocks it.
2. Claude reads two files.
3. Claude attempts a second action, which is also blocked.
4. Claude runs a command that one of the user's allow rules covers.
5. A third action is blocked.

Steps 2 and 4 don't break the streak. In terminal sessions with the countdown, blocks count as in a row even when file reads or commands covered by allow rules come between them. Step 5 is therefore the third block in a row, so auto mode pauses and the user is asked. Approving the prompted action resumes auto mode.

Now change one detail. Suppose that at step 5 a safety check separate from auto mode refused the classifier's own request. The action is still blocked, but Claude Code doesn't count that denial toward either threshold, so only the blocks at steps 1 and 3 have been counted.

The total counter matters in long sessions where blocks are scattered. When the twentieth block arrives and Claude Code asks for approval, it resets that count.